The token that retrieves the following page of an RBAC Group's members comes back inside the current response from `GET /v1/organizations/rbac_groups/{rbac_group_id}/members`. A client copies it into the `page` query parameter of its subsequent call, and the client's code should allow for null as well as a string. In the Claude API's List RBAC Group Members response, this value is named `next_page`. The RBAC Groups API serves Claude Enterprise organizations and no others.